A market-research firm has a large pile of survey comments to classify with Claude. The analyst's script loops over them, sends one request, waits for the answer and sends the next. Nobody reads the output until the whole run has finished.

Batch processing on the Claude API suits this shape of work. It has two stages. First, the program submits its requests to the batch API endpoints. Then it polls for results, meaning that it checks back repeatedly until they are available.

The script's loop therefore splits in two. One part builds a classification request for each survey comment and submits the requests to the batch API endpoints. The other part polls and collects the results. The Batch Processing documentation on platform.claude.com specifies the endpoints, the request format and how polling works.